**Cowork cloud session as the earlier trigger**

A Cowork cloud session is a sandbox where Claude runs code. Under the older rule of the Claude Enterprise Analytics API, a chat in Chat and Cowork unified counted as a session after moving into one, and it kept counting on later days. Uploads of some file types could cause the move. A replacement rule started rolling out on November 20, 2026, but each chat stayed on the older rule until the change reached it. Existing chats could switch later than new ones.